# Worked example: the spec adds a `message_delta` field

Suppose the OpenAPI spec behind anthropics/anthropic-sdk-typescript gains a new field on `message_delta`. The repository's `CLAUDE.md` names dropping such a field as a common mistake, and its rules shape the work as follows.

**Update both accumulators.** `MessageStream` and `BetaMessageStream` accumulate streams in parallel, so the change goes into each. Fixing only one of them is itself a listed mistake. Any stream error that comes up along the way is reported through `#handleError` and nowhere else.

**Attend to the tripwires.** A tripwire is a test that catches a missed member in a hand-written list of generated fields. For streams these are the `Record<keyof …, true>` constants in `tests/api-resources/MessageStream.test.ts` and `tests/api-resources/BetaMessageStream.test.ts`. The repository's other existing tripwire is `tests/lib/TracksToolInput.test.ts`. Listing generated fields by hand without one, in a place where a missed member would cause a bug, is what the guide warns against.

**Handle unions without throwing.** If the change involves a union, the known cases go in a `switch`, and an unknown member must not cause a throw. Where missing a member would cause a bug, the `switch` ends with this line:

```ts
default: checkNever(value)
```

`checkNever` comes from `src/internal/utils/values.ts`. Its parameter is a `never`, so compilation stops when a known member is left unhandled, while at runtime the call does nothing.

**Consider the variant where the types lack the field.** If a real response contains the field but the generated types can't represent it, that is a spec bug, as an unknown enum member or a nullability mismatch would be. A fault in generated plumbing, meaning request building, retries, SSE decoding or serialization, is a generator bug instead. Each is fixed at its origin, and a local patch that has to land first says in its PR that the real fix is upstream.